Delete RBAC Group is the Claude API endpoint that removes an RBAC Group from an organization. A caller sends the HTTP DELETE method to the group's path:

```
DELETE /v1/organizations/rbac_groups/{rbac_group_id}
```

The endpoint sits in the beta part of the Claude API reference and is open to Claude Enterprise organizations only. It has one restriction on which groups it can remove: a group provisioned by an identity provider, which has the source type `"scim"`, cannot be deleted through the API while a directory is connected.